A job board tidies employers' postings with the Claude API. The reviewer of its Okta sign-in change wants a single place that says which machine gets in, as whom, in which workspace and for how long.

In Workload Identity Federation, that place is the federation rule. Anthropic's Okta example reads:

```json
{
  "name": "okta-pipeline",
  "issuer_id": "fdis_...",
  "match": {
    "subject_prefix": "0oa1b2c3d4e5f6g7h8i9",
    "audience": "https://api.anthropic.com"
  },
  "target": { "type": "service_account", "service_account_id": "svac_..." },
  "workspace_id": "wrkspc_...",
  "oauth_scope": "workspace:developer",
  "token_lifetime_seconds": 600
}
```

`issuer_id` points to the registered federation issuer. Inside `match`, `subject_prefix` holds the Okta service app's Client ID, which Okta places in `sub`, and `audience` holds Anthropic's fixed URL. The `target` is a service account, `workspace_id` names the workspace, the scope is `workspace:developer`, and the token lifetime is 600 seconds. The Console wizard and the Admin API take the same values.